# Design note: directory layout for a Claude Code plugin

**Context.** The `deploy-tools` plugin needs extra skills, an extra hooks file and an eval directory. Its manifest, `plugin.json`, will contain:

```json
{
  "name": "deploy-tools",
  "skills": ["./extra-skills/"],
  "hooks": "./config/extra-hooks.json",
  "experimental": { "evals": "quality/evals" }
}
```

**Decision 1: every referenced file stays inside the plugin root.** Pointing at a sibling directory through `..` was rejected. A component path that resolves outside the root doesn't load, and the `/plugin` **Errors** tab shows `<component> path escapes plugin directory: <path>`. The `claude plugin validate` error for it is `Path contains ".." which could be a path traversal attempt`. Should the plugin later add an `mcpServers` or `lspServers` file, an absolute path or a `..` there yields a `path not read` message.

**Decision 2: no placeholder paths.** A component path must exist. A missing one doesn't load, shows as `<component> path not found: <path>` in the **Errors** tab, and draws `Path not found` from `claude plugin validate`, which inspects the paths under every component key.

**Decision 3: the defaults aren't repeated in the manifest.** The `skills` key adds to its default, so `skills/` is still scanned and `./extra-skills/` loads alongside it. The `hooks` key merges, as `mcpServers` and `lspServers` do: the default file loads first and the manifest's declarations merge into it.

**Decision 4: one eval directory, as a string.** An array would gain nothing, because only its first entry is used. `experimental.evals` isn't a component path, so the component path rules don't cover it and the `./` prefix is optional. It names a directory below the plugin root, and `claude plugin eval` checks the value at run time.